Switching Claude Tag, Claude's presence in Slack, on or off for one workspace or one channel is possible only on the Enterprise plan. In a company that handles protected health information (PHI), turning on a channel's switch amounts to approving that channel as PHI-free, so it matters who can do it. Those per-scope switches, and the broader `Enable Claude Tag in Slack` switch, can be changed by any Claude Tag admin. For that reason, `Claude Tag Admin` permission belongs only with people whom the organization trusts to make that approval.